The `/math-proof:siege` skill in Claude Code's math-proof plugin does not always resume when its run directory DIR already contains state.md. It stops in two cases. If DIR/problem.md holds a different problem from the one given, it says in one sentence that the directory belongs to a run on another problem. If state.md records "phase: finished", it reports where DIR/proof.md is, and also DIR/result-so-far.md if that file exists. Both messages tell the user how to select a fresh run with this setting:

```
DIR=<another directory>
```